A ticket lands on Amara's desk at a software company on Claude Enterprise. It asks her to put someone in a group and lists two long identifiers with no labels. She needs to work out which is the person and which is the group.

The example values for the Claude API's Add RBAC Group Member endpoint offer a clue. There, the User ID begins with `user_`, as in `user_01WxYzAbCdEfGhJkMnPqRsTu`, and the RBAC Group ID begins with `rbac_group_`, as in `rbac_group_012rppKaSVsmTo6NqRDXQXNF`. If the ticket's identifiers follow those examples, the `rbac_group_` value goes in the path of `POST /v1/organizations/rbac_groups/{rbac_group_id}/members`, and the `user_` value goes in the body as `user_id`.

Amara can use the endpoint because it serves Claude Enterprise organizations only, provided the group was not provisioned by an identity provider (source type `"scim"`).